An IP paralegal has three contracts to get reviewed, one saved as a PDF on his laptop, one kept in Google Drive and one that arrived in the body of an email. He wonders whether they must be converted to a single format. They need not be. The ip-clause-review skill of the ip-legal plugin, in Anthropic's anthropics/claude-for-legal repository, is invoked as `/ip-legal:ip-clause-review` and accepts a file path, a Google Drive link or pasted text. Its argument hint reads `[file path | Drive link | paste text]`, and its examples are:

```
/ip-legal:ip-clause-review ~/Documents/vendor-sow.pdf
/ip-legal:ip-clause-review https://docs.google.com/document/d/...
/ip-legal:ip-clause-review
```

The first form suits his PDF and the second his Drive document, while the emailed contract can be pasted as text. If he runs the command without providing any agreement, the skill tells Claude to ask for one.